Sketching the architecture of an agent that checks campsite availability on park websites, a developer draws three boxes: Claude, Anthropic's TypeScript SDK, and a browser. She can't tell which box turns "go to this page" into a real page load.

A fourth box is missing, and it is called the driver. In the browser and computer toolsets, beta classes in the Python and TypeScript SDKs, the driver is the component that actually operates the browser or desktop. The SDK runs any configured checks, sends each passing call to the driver, and builds the result from what comes back.

Supplying the driver is the developer's part, and there are two routes. She can take a driver that a provider publishes, or write her own with a browser automation library such as Playwright. A provider's driver is the recommended starting point.